**What's a safe way to check that my attestation allowlist alert works?**

*I built the SIEM rule for Security posture edits by people outside our allowlist and want to watch it fire without messing anything up.*

Pick a person who can attest but isn't on your list. Ask them to attest to a control that has no attestation and whose result no one relies on, then clear that attestation. The choice of control matters, because the attestation can change its result until cleared. Both activities can take a while to reach the Compliance API Activity Feed, so allow time for this rule to fire, where `allowed_user_ids` is your list:

```sql
type == "org_security_control_attestation_updated"
AND actor.type != "system_actor"
AND NOT (actor.type == "user_actor" AND actor.user_id IN allowed_user_ids)
```